When a memory store is attached to an agent session in the Managed Agents beta of the Claude API, it is represented by its own resource object, distinct from `BetaManagedAgentsFileResource` and `BetaManagedAgentsGitHubRepositoryResource`. That object is called `BetaManagedAgentsMemoryStoreResource`, and it is one of the three types listed as returns of `POST /v1/sessions/{session_id}/resources/{resource_id}`.